**`az aks nodepool update` to disable LocalDNS**

`az aks nodepool update` turns off LocalDNS, the AKS node DNS proxy, in a pool that already exists. Self-hosted Claude Managed Agents needs the proxy off for `closed` and `gateway` egress modes. Run the update when the test from the release archive's documentation reports LocalDNS as on, using Microsoft's template saved as `localdns.json` with top-level `mode` set to `Disabled`:

```bash
az aks nodepool update --resource-group my-group --cluster-name my-cluster --name mypool \
  --localdns-config ./localdns.json
```

The pool's nodes are reimaged. Running commands stop, and `/workspace` files are kept.